Omar generates quiz questions one at a time and asks Claude to write `###END###` after each. His code cuts off everything after that marker, which means that the extra text is generated only to be thrown away.

The optional `stop_sequences` array in the Claude Messages API (`POST /v1/messages`) lists custom text sequences that cause the model to stop generating:

```json
{"stop_sequences": ["###END###", "Next question:"]}
```

The response tells Omar how generation ended. When the model completes its turn naturally, `stop_reason` is `"end_turn"`. When it encounters one of his custom strings, `stop_reason` is `"stop_sequence"`, and the response's `stop_sequence` field contains the sequence that matched. With two strings in the array, he reads `stop_sequence` to learn which one ended the output. The request parameter is plural, while the response field is singular.